**`archive` and `DELETE` compared**

`client.beta.memory_stores.archive()` (Python) and `DELETE /v1/memory_stores/{memory_store_id}` both retire a Claude Managed Agents memory store (beta), with different results. Archiving turns the store read-only and blocks it from being attached to new sessions:

```python
client.beta.memory_stores.archive(store.id)
```

No unarchive operation exists, so an archived store stays archived. The `DELETE` request goes further: the store, every memory in it and every memory version (the immutable record created by each change to a memory) are removed permanently.